**Several agents, one set of files**

Some jobs call for several agents to operate on the same files, for example when a lead agent hands parts of a directory to helpers. In Claude Managed Agents (beta), this arrangement puts all of the agents in one container with one common filesystem, under one session. The lead agent is known as the coordinator, and it passes tasks to the others without leaving that session. The feature's name is the multiagent session.